**No pod, no sidecar: how does the process get its token?**

A Claude API client installed directly on a VM or physical server has no pod volume to share with a sidecar container. It still needs a regularly refreshed JWT-SVID, SPIRE's signed identity token, for Workload Identity Federation. A directory shared between the workload and the token fetcher fills that role, with both pointed at it. The fetcher is spiffe-helper, deployed on such hosts as a system service next to the workload.